**Any data on how much time developers spend on API work?**

Postman's 2025 State of the API report has a figure: 69% of developers spend more than 10 hours a week on API-related work. The report identified testing, development and documentation as the most time-consuming parts of that work. Anthropic's case study on Postman cites the finding as the background to Postman's decision to build Agent Mode, its Claude-powered assistant for automating API workflows. The number comes from Postman's own 2025 report and is Postman's finding.